**Testing the link to the code**

Before sprint planning, Hiroshi, a tech lead for a mobile app, wants to be sure the assistant in Slack can see his team's code. His organization linked its code host and granted one repository last week, but nobody has tried it yet.

Claude Tag, which is Claude in Slack channels on Team and Enterprise plans, reaches GitHub through the Claude GitHub App, and its GitHub check is a single question. Hiroshi runs it after GitHub is connected, and he asks about a repository that was granted, substituting its real name:

```text
@Claude list the open pull requests in your-org/your-repo and who each one is waiting on
```

The check passes when Claude lists the pull requests. A team that hasn't connected GitHub doesn't run this check.